Two senior engineers at a Denver startup work with Claude for most of the day and keep running out of room. Their manager has agreed to pay for more capacity and asks finance what the higher tier would cost for just those two.

On the Claude Team plan, the higher-capacity option is the Premium seat, which has all Standard seat features and significantly more usage. A Premium seat costs $125 per member per month billed monthly, or $100 per member per month billed annually. For two engineers, that is $250 a month with monthly billing, or the equivalent of $200 a month with annual billing.

Finance should add tax, because these US prices exclude applicable taxes. Other regions differ in pricing, currency and tax handling, and prices and plans are subject to change at Anthropic's discretion.